Release notes, enablement and launch plans can be automated, by the account of one Claude marketplace listing. The same listing says that coding agents can be given context to build with, that progress can be tracked, and that the loop on documentation can be closed. These items together form the "Delivery" capability of the Dragonboat plugin for Claude.